**Deciding who can send model requests to your provider**

Model requests can reach an organization's inference provider from Claude Desktop on the Enterprise Admin Console's settings, from Claude Desktop on some other configuration, or from a different app. An administrator who wants one rule about who may send those requests, regardless of their origin, sets it in the inference provider's own access policies. That control stays in effect even after a user has left the organization's Claude Desktop settings.